tlog-tiles, published by C2SP at `https://c2sp.org/tlog-tiles`, is an open specification describing how to serve a transparency log (an append-only, tamper-evident record). A log in this format consists of signed checkpoints plus static, cacheable tiles that hold hashes and entries. Clients download the hashes and calculate every proof on their own. Anthropic's Access Transparency log, in beta on the Compliance API, follows this format, which means tooling built for tlog-tiles can parse the log's checkpoints, tiles and proofs.